`claude-opus-5` and `claude-opus-4-8`, `claude-sonnet-5` and `claude-sonnet-4-6`, and `claude-fable-5` have something in common: each is described as still served while a newer model exists in its family. The label for that status is "superseded". These IDs are the examples given for it in the `model-check` command of the anthropics/claude-cookbooks repository, which Claude uses to review model references in a pull request's changed files.